**Handling `pause_turn` correctly in code execution**

`pause_turn` is the stop reason that the Claude API may return after pausing a long-running turn that uses the code execution tool. Handling it has two parts. First, pass the response back as-is in a subsequent request, which lets Claude continue the turn. Second, put the `id` from that response's `container` object into the top-level `container` parameter. Skipping the second part runs the request in a new container, and the files written earlier in the turn are lost.